**Code review: context-management constants for a Claude API agent**

A pull request adds these Python constants. The variable names belong to the application, while the string values have to match the Claude API exactly.

```python
COMPACTION_ID = "compact_20260112"
COMPACTION_BETA = "context-management-2025-06-27"
COMPACTION_TRIGGER_TOKENS = 40_000

CLEARING_ID = "clear_tool_uses_20250919"
CLEARING_BETA = "compact-2026-01-12"

MEMORY_ID = "memory_20250818"
MEMORY_TRIGGER_TOKENS = 100_000
```

**Comment 1: the beta headers are swapped.** Per the Claude Cookbook context engineering notebook (March 20, 2026), server-side compaction, which summarizes the conversation, pairs `compact_20260112` with `compact-2026-01-12`. Tool-result clearing, which replaces old tool outputs with placeholders, pairs `clear_tool_uses_20250919` with `context-management-2025-06-27`.

**Comment 2: the compaction threshold is too low.** Compaction's `trigger` has a minimum of 50K tokens and a default of 150K, so 40,000 is below the floor. Consider also whether the agent needs the other two options, `instructions` and `pause_after_compaction`.

**Comment 3: remove the memory threshold.** The memory tool, which keeps notes outside the context window, is invoked by the model as a tool call. Compaction and clearing fire server-side on a token count, but memory does not. Omitting a beta constant for `memory_20250818` is correct, because the tool is standalone.

**Comment 4: clearing relies on defaults.** That gives a `trigger` of 100K tokens and a `keep` of 3 tool uses. Clearing also accepts `clear_at_least`, `exclude_tools` and `clear_tool_inputs`.

Corrected version:

```python
COMPACTION_ID = "compact_20260112"
COMPACTION_BETA = "compact-2026-01-12"
COMPACTION_TRIGGER_TOKENS = 50_000

CLEARING_ID = "clear_tool_uses_20250919"
CLEARING_BETA = "context-management-2025-06-27"

MEMORY_ID = "memory_20250818"
```